An infrastructure lead runs a small internal web service that decides whether certain actions are acceptable. Today each developer's Claude Code runs a shell wrapper that reads an event and forwards it to the service, and he is tired of maintaining that wrapper.

The wrapper is a command hook (`type: "command"`). Claude Code runs a shell command, passes the event's JSON input on stdin, and reads results from exit codes and stdout. That suits logic that lives in a script.

Since his logic lives behind a URL, an HTTP hook (`type: "http"`) fits better. Claude Code sends the event's JSON input as an HTTP POST request to the URL, and the endpoint answers in the response body. That body uses the same JSON output format as command hooks. If `allowedHttpHookUrls` is defined in settings, the handler runs only when its URL matches the merged allowlist.